**If we never call the promote endpoint, does the plugin stay unpinned?**

*We deliberately avoid choosing a served version through the Claude Enterprise Plugins API so uploads keep going live. Is that enough?*

No, because people working outside the API can pin it too. An organization-owned plugin gets `served_version_pinned: true` through either of two other actions: an administrator chooses a version in claude.ai, or a member or administrator publishes a version into the plugin and the publish goes through.

Such a pin is as permanent as one set with `POST /v1/organizations/plugins/{plugin_id}`; there is no unpinning. Afterward, your API uploads are stored but not served until someone chooses them. Have your job read `served_version_pinned` from `GET /v1/organizations/plugins/{plugin_id}` instead of assuming it is still `false`.